`aiplatform.endpoints.predict` is the IAM permission that an identity needs in order to call Claude Models on Google Cloud (Google managed), the Claude offering Google operates as part of Agent Platform. The permission reaches the identity through an IAM role that includes it. Agent Platform User, whose role ID is `roles/aiplatform.user`, is one such role.